Troubleshooting Claude Code plugin policy on a machine begins with four symptoms. First, the managed file didn't parse: invalid JSON in `managed-settings.json` stops Claude Code from starting. Second, the managed source didn't load, so `/status` lacks `Enterprise managed settings`. Third, a user reports a marketplace (a catalog of plugins) as `blocked by enterprise policy`. Fourth, a plugin that the user disabled in `~/.claude/settings.json` still loads because another settings source re-enabled it.